Sometimes a property already has a typed field on the response struct, yet you want the JSON text that the Claude API returned for it. The Anthropic Go SDK provides this through the struct's `JSON` field, and calling `Raw()` on the matching entry yields the string. Properties missing from the struct go through `message.JSON.ExtraFields` instead. For the ID of a `message` from `client.Messages.New()`, the call is `message.JSON.ID.Raw()`.

```go
fmt.Println(message.JSON.ID.Raw())
```